**Turn counts in the Claude Agent SDK**

The number of turns in a Claude Agent SDK session, where a turn is one pass through the agent loop, depends on the task. A quick question such as "what files are here?" might take two or three turns: one or two that call the `Glob` tool, then one that responds with the results. A complex task such as "refactor the auth module and update the tests" can chain dozens of tool calls across many turns as Claude adjusts after each result.